**Reading every page of a workspace's service account members**

When a workspace has more service accounts than fit on one page, the Claude API delivers them across several responses linked by an opaque cursor. Take the cursor from one response, send it with the next request, and stop once the cursor comes back null. On List Service Account Workspace Members (`GET /v1/organizations/workspaces/{workspace_id}/service_accounts`), the cursor arrives in the `next_page` field and goes out in the optional `page` query parameter.